A Python check that Femi's team had wired into Claude Code ran on his colleagues' machines but never on his. His copy lived under a folder called `Work Projects`. In the conversation view he noticed this notification:

```text
Stop hook needs quotes around a path with a space (check.py)
```

It means the hook's script didn't run. Claude Code shows it for an `asyncRewake` hook written in shell form, when the hook's `command` has an interpreter such as `python3` followed by an unquoted path placeholder, and the path that the placeholder resolves to contains a space. The command looked like `python3 ${CLAUDE_PLUGIN_ROOT}/hooks/check.py`.

The notification tells Femi where to look. It begins with the hook's event name, here `Stop`, and names the script in parentheses, here `check.py`. Wrapping the path in double quotes in that hook's `command` fixes it.